Reading his server logs late one evening, a freelance engineer sees that Anthropic did notify his endpoint when his agent finished, but the body holds almost nothing. He suspects a truncated request.

Nothing was lost. In Claude Managed Agents, the `session.status_idled` webhook payload, sent when a session goes idle, is deliberately thin: `{type, id}`. The skill.md file of the Slack quickstart (`managed-agents/slack` in Anthropic's claude-quickstarts repository) calls the webhook "a doorbell, not a delivery" and summarizes the pattern as "Push the signal, pull the data."

His handler takes the ID and makes two follow-up calls:

```
sessions.retrieve(id)      // metadata
sessions.events.list(id)   // output
```

The first returns the session's metadata, and the second returns the events that hold what the agent wrote.